**A plugin in `.claude/skills` that doesn't load in a Code session of Claude Desktop on 3P**

In a Code session of Claude Desktop on third-party (3P), a user may find that plain skills from a `.claude/skills` folder load while a plugin in that folder doesn't, leaving the plugin's hooks and MCP servers inactive. The user may also find `/plugin-authoring` turned off. Both effects follow from an administrator setting `userPluginMarketplacesEnabled` to `false`, and the effect on plugins in `.claude/skills` folders holds in version 6.28899.2 or later.